**Two builds even when only the sandbox changes**

Wanting Git in the agent's sandbox still means building two images for Claude Managed Agents (beta) on your Kubernetes cluster. Both are built from the repository at the release's tag and pushed to a registry of yours. Their names are fixed as `cma-sandbox` and `cma-dispatcher`, and their tag is the chart's version. Pinned digests, if you use them, have to be those of your own builds. The setting that directs the `cma-sandboxes` Helm chart to your registry is `image.registry`.